A new hire at a furniture maker sees the word "failed" in a result and assumes that the comparison tool has found a discrepancy. A second control, with nothing stored, worries him too.

Neither is a mismatch in the worked example of the daily Security posture check for Claude Platform's Compliance API. For `directory_sync_enabled`, the stored Activity Feed activity is `attested` with `accepted_risk`, created at `2026-10-20T15:04:00.220114Z`. The endpoint returns `failed_check_accepted_risk`, `in_force`, and the same time in `attested_at`. That status pairs with `accepted_risk`, so the control fits row 1 of the decision table: Match, nothing to do.

For `allowed_invite_domains`, nothing is stored, and the response is `descriptive` with `attestation` `null`. Rule S4 skips any entry whose `status` is `descriptive`, `not_applicable`, or `not_evaluated`, so this control is set aside before any comparison.